**Q: Since Claude pulls the real gift data through the Blackbaud connector, I figure its thank-you letters are good to send as they are. Fair?**

Not quite. Review AI-generated communications before you send them, and be especially careful when sensitive donor data is involved.

What the Blackbaud connector does give you is a personalized draft. Claude retrieves the donor's information and gift details from Raiser's Edge NXT and writes thank-you notes or donor outreach that refer to specific gifts. For instance:

```
Draft a personalized thank-you email to Sarah Johnson for her recent $500 donation to the Building Fund campaign.
```

Drafting this way suits following up on donations and acknowledging major gifts. Read the draft over, and then send it.